**How does a hill-climb results row show which score a judge's comment belongs to?**

Through the metric id. In `results.jsonl` for an eval hill-climbing run on a Claude app (`/claude-api hillclimb`), `grade` holds scores and its sibling `explanation` holds judge reasoning, and both are keyed by the same ids:

```json
{ "grade": {"pass": 1, "quality": 7.2, "verbosity": 3.0},
  "explanation": {"quality": "Cites two sources; balanced."} }
```

The comment sits under `quality`, so it explains the 7.2. `pass` and `verbosity` have no entry, which is fine: `explanation` is optional and meant for metrics of kind `judge`. The dictionary form of `grade` isn't mandatory either, since a plain bool or number is accepted.